**Q: If I write "never run this command" in our company-wide CLAUDE.md, Claude Code will hard-block it for everybody, correct?**

No. A managed policy CLAUDE.md gives Claude organization-wide behavioral guidance, and the Claude Code client doesn't enforce it as a rule. You deploy it as a file at the managed policy path rather than through a setting key.

It's the right tool when you want Claude to receive the same guidance across the organization. When you need Claude Code itself to deny a specific tool or command, use a permission rule in managed settings instead: `permissions.deny` denies specific tools and commands, and `permissions.allow` allows them.